**Q: I'm a PM, and I heard I can ask the claude-for-legal Product Counsel Plugin a quick question myself instead of kicking off a whole review. True?**

True. The `/product-legal:is-this-a-problem [question]` command in Anthropic's claude-for-legal Product Counsel Plugin is designed for product managers to self-serve. For example:

```
/product-legal:is-this-a-problem "Can we A/B test the pricing page?"
```

You get a same-minute triage answer calibrated to your company's risk table, which the plugin builds from past launch reviews during setup. It suits the kind of quick question that turns up in Slack. The command answers fast and routes you to a real review when it should.